**Q: How does Anthropic's clinical-trial-protocol skill handle scans and physical exams? Does every visit get a full exam?**

Full exams happen at two points. For protocol Section 8.2, the clinical-trial-protocol skill in the healthcare plugin (anthropics/healthcare) calls for a complete physical examination of all body systems at baseline and at the final visit. Interim visits get a directed examination that focuses on findings related to the study intervention.

For imaging, the skill lists three sets of assessment criteria: RECIST v1.1, modified RECIST or WHO criteria. Images are stored in PACS, in DICOM format. The imaging text also covers modality, anatomical coverage, acquisition details such as contrast and slice thickness, and central imaging review where applicable.